**Q: I keep seeing people recommend a "think first" line for JSON reasoning tasks on Claude Sonnet 5.5. Does it pay off equally at every effort level?**

No, the payoff depends on the level. The line goes at the end of the system prompt, with adaptive thinking on:

```text
Think the problem through before you answer.
```

`high` effort gets the best trade. On structured-output tasks that take a few steps, such as totaling figures, Claude Sonnet 5.5 comes close to its `xhigh` accuracy, and output tokens rise only modestly.

`low` and `medium` gain less for more. Accuracy does go up at those levels, but it stays below what the model reaches at `high`, and the increase in output tokens is larger than the one you see at `high`.